**Creating applicants and verification links from Claude**

Creating an applicant from Claude is split across two tools, named for the kind of applicant: `applicant_create_individual` for an individual and `applicant_create_company` for a company. A third tool, `verification_link_create`, covers verification links. These three are the only tools with "create" in their names in the Sumsub integration, the Claude marketplace listing that links Claude to a user's Sumsub account.